**Per-customer metering question: when should I read `usage.iterations` and when is plain `usage` fine?**

It depends on how many models served the turn. For a Resumable Messages (beta) turn that the Claude SDK resumed automatically, `usage` is the total of the turn, already covering the requests the SDK made, so with a single model it's the number to record.

When more than one model served the turn, `usage` covers only the last model. Metering from it alone would leave out the work of the earlier models. `usage.iterations` covers all of them, so read that field for any turn that involved several models.